**Capacity question: how are rate limits grouped across Claude Fable 5, Claude Fable 5.1, and Claude Fable 5.2?**

There are two groups. Claude Fable 5 and Claude Fable 5.1 count against one limit that they share. Claude Fable 5.2 has its own rate limit, separate from that shared one.

In practice, the headroom you see for `claude-fable-5-1` describes the shared limit and tells you nothing about the limit that applies to `claude-fable-5-2`. Look up your rate limits for Claude Fable 5.2 and compare them with your expected load before you move production traffic over. Treat this as its own migration step alongside updating the model name.